**`CLAUDE_CODE_SIMPLE`**

`CLAUDE_CODE_SIMPLE` set to `1` runs Claude Code with a minimal system prompt and the Bash, file read, and file edit tools. It is equivalent to passing the `--bare` flag. MCP tools supplied through `--mcp-config` are still available. For the Anthropic API, set `ANTHROPIC_API_KEY` in the environment or supply an `apiKeyHelper` in `--settings`.

```bash
export CLAUDE_CODE_SIMPLE="1"
claude
```